**Failed versus skipped variants in Claude for Manufacturing**

The design-space-explore skill, part of Anthropic's Claude for Manufacturing plugin, builds CAD variants from a base model and logs each one in a variant manifest. Two statuses cover variants that did not come out, and the skill treats them as different facts.

| | `status: regeneration_failed` | `status: skipped` |
|---|---|---|
| Meaning | A limitation of the CAD model, discovered at generation time | A configuration that was never viable to attempt |
| Cause | Geometry self-intersects or a feature fails to rebuild | The variant would have varied only a parameter that the parametric check found isn't driving the model |
| `status_detail` | Which feature failed and why, where the tool reports it | A pointer back to `requested_not_driving` |
| Manifest row | Kept | Kept |

Regeneration failures are considered normal, not bugs. They occur routinely at the extremes of a range, such as a fillet radius too large for the available edge length or a wall thin enough to intersect a rib, and they do not abort the batch.

A useful failure detail looks like this:

> *"Rib fillets self-intersect at 5.0mm wall thickness with 4 ribs; feature Fillet3 failed to rebuild."*

By contrast, "failed to regenerate" is barely better than leaving the row out. Knowing the feature and the reason lets someone decide whether the design truly doesn't work at that extreme or whether the failure is an artifact of how the model was built.

Claude is instructed never to drop either kind of row. A manifest of successes alone describes a smaller design space than the one explored. The `trade-study-report` skill, which scores from the manifest, would then work from an incomplete picture without knowing that anything was missing.